**I assume a very long Claude Managed Agents session eventually fills its context and I have to start a fresh one, paying for the whole history on each turn until then. Correct?**

Two built-in session features address those worries. The first is context compaction: when a session approaches the maximum context, the API automatically condenses the session history so that the interaction keeps going.

The second is prompt caching. Historical tokens that repeat are cached, which reduces both processing time and cost. The price of a cache read differs by model, so no single figure applies to every agent. To see what a particular session has consumed, fetch it and read the token counts and `list_cost` in its cumulative `usage` object.